Farah's deployment job uploads her team's packaged skills and, on failure, prints only the HTTP status. A bare 409 told her nothing about which conflict she had hit, so she began matching words in the message text.

The Create Plugin endpoint (`POST /v1/organizations/plugins`) of the Plugins API, for Claude Enterprise organizations only, has a dedicated place for this. Its specific error codes appear as the value of `error.details.error_code` in the response body. One status can stand for several codes: a 409 is either `plugin_name_taken` or `skill_name_taken`, and three different codes share 400. Farah changes the job to read `error.details.error_code` and branch on it. The endpoint can also return the Claude API's general HTTP errors, so she keeps a fallback branch that logs the status and body whenever none of the endpoint's own codes matches.